Suppose a C# application reaches into a part of its Claude API client library that is accessible but undocumented and never meant for outside callers, and the code stops working after a minor package upgrade. That outcome is permitted by the release policy. Being technically public doesn't shield such a part from incompatible changes between minor versions. This is one of two listed exceptions to SemVer (Semantic Versioning) in the Anthropic C# SDK, the `Anthropic` package on NuGet: the exception for library internals.